**Is there a deny-by-default option for tools in Claude Managed Agents?**

There is. On the agent toolset, set `default_config.enabled` to `false`, then enable only the tools the agent needs. This is the recommended way to give an agent on Claude Managed Agents (beta) the smallest tool set.

The spelling depends on the SDK language:

| Language | Setting |
| --- | --- |
| Java, PHP | `defaultConfig.enabled` |
| C#, Go | `DefaultConfig.Enabled` |
| Standard form | `default_config.enabled` |

Work out which tools the job actually calls for and turn those on individually. If an agent's task never involves running commands, leave that tool disabled.